**I inherited a Ruby app and need Claude traces. What do I check before touching Bundler?**

*Not sure what the previous owner installed.*

Open the `Gemfile` and look for `anthropic`, the Anthropic Ruby SDK gem, because that decides your first command. If the gem is already listed, update it:

```bash
bundle update anthropic
```

If it isn't listed, add it:

```bash
bundle add anthropic
```

Next, find out whether the application uses the OpenTelemetry SDK. If it doesn't yet, install it with a console exporter, which prints spans (the records of the SDK's requests and tool uses):

```bash
bundle add opentelemetry-sdk
```

A Ruby application that already uses the OpenTelemetry SDK doesn't need that last command.